Durable execution, capability discovery, delegation, and multi-turn interaction are handled by ad hoc conventions when an agent-backed system is presented as an ordinary tool or connected through an integration specific to one framework. Those two approaches are the typical ones today. This assessment comes from the mission statement of the Agents Interest Group in the Model Context Protocol (MCP) community, which exists to make such interactions interoperable over MCP.